A job title alone is never grounds for assigning a contact a persona such as Champion or Gatekeeper. When Common Room's Spark research is missing, meaning `sparkSummary` is null, Claude may still work out a persona from real activity like recent actions or website visits, provided it tells the user the persona is inferred. If there is no activity either, the answer is Unknown. These limits are written into the contact-research skill of the Common Room plugin.